**The reminder disappeared after the first tool result**

An agent that runs its own tools adds a one-turn note such as "Cite file paths" once, and the model receives it only until the first tool results come back. Those results arrive in a `user` message, and even one holding only `tool_result` blocks clears a turn-scoped system message (`clear_at: "next_user_message"`, Claude Messages API beta `mid-conversation-system-clear-at-2026-08-21`). A fresh copy must be appended after every `tool_result` message; on Claude Sonnet 5.5, which might ignore such frequent reminders, less often. Server-side tool loops and `pause_turn` continuations differ, as they add no user message and the note keeps rendering.